Managed Agents: Daily Brief is a quickstart in Anthropic's claude-quickstarts repository on GitHub. It is a scheduled agent, built on Claude Managed Agents, that reads your Slack channels and GitHub pull requests each weekday and posts one short brief to Slack. The whole deployment is defined as files: the agent, the environment, two memory stores, a vault and a cron deployment. Those files are applied with this command:

```
ant apply
```